**When retrying Terraform gets you nowhere**

Repeating an apply can't fix a bucket name that belongs to someone else's AWS account, and in that failure no resources have been made. A different name is required. In the Claude Console, remove the storage destination for the conflicting name and connect a replacement. For Amazon S3 customer-owned storage in the Enterprise Frontier Safeguards (EFS) beta, the Terraform commands to use afterward are the ones issued for that replacement by the **Connect storage** dialog.